**Q: My final Claude API setup keeps several latency changes. How do I show what each one actually contributed?**

It depends on how you found them. If you measured every change by itself against the current setup, give each one's own measured ratio, and label it as measured alone. The label matters since the effects of separate changes don't simply add up. If the configuration came out of a search over many combinations, report instead how the result moves when that one change is removed and the rest stay in place. List these contributions under the result they belong to. Don't pay for an extra billed run only to fill in the report.